**I'm going through the Picsart Media Studio tool list. I believe it has dedicated entries for Drive, plus ones for export and job status. Did I get that right?**

Yes. The tool list for Picsart Media Studio in the Claude marketplace includes two tools with "drive" in their names, `picsart_media_drive_list` and `picsart_media_drive_save`. It also includes `picsart_media_export` and `picsart_media_job_status`.

The listing shows these as names only, with no parameters or per-tool descriptions. For context, it describes the plugin as able to use Picsart Drive files as input and to save results to your Picsart Drive, and it names previewing and exporting as one of its uses, with the sample prompt "Show me a few frames, then render it as an MP4 and a GIF."